**Reply to a colleague: editing the allowlist did not bring the tunnel up**

> Our MCP tunnel won't connect. I added more ranges to `upstream.allowed_ips` and nothing changed. What else should I allow?

Nothing more in that list, so please revert those additions. In an MCP tunnel on Claude Platform (research preview), `upstream.allowed_ips` controls IP validation on the connection from the proxy to your upstream MCP servers. A tunnel that won't connect is failing earlier, on the outbound hop from cloudflared to the tunnel edge, and the egress range for that hop is defined separately in the tunnel's network requirements.

Start with the cloudflared logs and test the two common causes:

- **The token.** Confirm that `TUNNEL_TOKEN` is set, that it has not expired, and that it was copied exactly.
- **The port.** Confirm that no firewall is dropping outbound TCP/UDP traffic on port 7844 toward the tunnel edge.

Once cloudflared connects, the next layer is inner TLS between Anthropic and your proxy. You mentioned that you reused a server certificate issued for an internal hostname, so watch the proxy log for `tls handshake failed`. The certificate's Subject Alternative Name has to match the wildcard `*.<tunnel-domain>`, using the domain assigned to your tunnel, and an internal hostname does not satisfy that. The same message also calls for checking the certificate's expiry and its CA registration.

The allowlist belongs to the third and last layer, routing and IP validation toward the upstream server. Diagnose the layers in that order, and return to `upstream.allowed_ips` if the proxy reports an IP validation failure.